Leasing teams, brokers, asset managers and property owners are the audience named for one commercial leasing plugin in the Claude marketplace. The listing characterizes them as users "who need timely, reliable insights to make confident decisions". The plugin built for these four groups is Yardi Deal Manager, which lets them query their Yardi Deal Manager data by talking with Claude.